An agent that you cut off from an MCP server needs to be cut off again, and anything you deleted after your backup needs deleting again. These repeat actions apply when self-hosted Claude Managed Agents is rolled back to a release that has workload authorization grants (beta) and the rollback involved a restore. The reason is the restore itself, which can undo what changed after the backup.